# Design note: when a Claude for Government change takes effect

An administrator who changes a setting on the Config page needs to know when members will feel it. The September 2026 releases of Claude for Government show four different timings.

**Immediately.** Release 2026.09.10.1 changed the "Claude Code" and "Claude for Microsoft 365" switches under Config > Product availability. Turning either product off began to affect already signed-in members at once, with no wait for the product to re-read its settings. Someone signing in to Claude for Microsoft 365 while it is off is told so on the sign-in page.

**At the next save.** Release 2026.09.11.1 made a breaking change to **Telemetry endpoint**: stricter checking of the host name on save. A previously saved address stays in place until the setting is next changed.

**For new additions only.** "Let members add plugin marketplaces" and "Let members add their own plugins" arrived in release 2026.09.10.1 under Config > Integrations, at the tenant, organization, and group levels, both off by default. Unless an admin turns them on, members on Claude Desktop 1.37937.0 or later cannot add either kind, yet anything they added earlier keeps working.

**With a supporting app release.** "IPv6 in the sandbox", added in 2026.09.10.1 under Config > Access and models at the same three levels and off by default, lets sandbox tools in Claude Desktop on macOS and Windows reach IPv6-only hosts in Cowork tasks. It depended on a Claude Desktop release that supports it. Release 2026.09.15.1 tied the model catalog change to app support as well: a supporting Claude Desktop asks the Claude for Government host, not `downloads.claude.ai`, for model names, descriptions and effort options, and retains its current catalog when the host has none.